When a developer on a Claude for Teams or Claude for Enterprise plan isn't getting the organization's server-managed settings in Claude Code, running `/status` in a session or `claude doctor` shows whether the fetch was skipped and why.

```bash
claude doctor
```

One cause is the developer's own shell environment. Claude Code doesn't fetch the settings when the shell exports `ANTHROPIC_BASE_URL` with a non-default value or any `CLAUDE_CODE_USE_*` provider variable.